**A "search the web" switch that follows the model**

Fatima's newsroom assistant has two switches, one for searching the web and one for running code. Editors can change the Claude model behind the assistant, and Fatima wants each switch to appear only when the chosen model supports the matching tool.

The Get a Model endpoint of the Claude Models API, `GET /v1/models/{model_id}`, provides the flags. In its example response, `capabilities.server_tools` has an overall `supported` flag plus entries for `code_execution` and `web_search`, each with a flag of its own:

```json
"server_tools": {
  "code_execution": {"supported": true},
  "supported": true,
  "web_search": {"supported": true}
}
```

She reads `capabilities.server_tools.web_search.supported` for the search switch and `capabilities.server_tools.code_execution.supported` for the code switch. The example also has a separate `code_execution` key directly under `capabilities`, so her code spells out the full path.